**I've heard Zoom has dedicated classic scopes for phone numbers in "Number Management", with one meant for sub accounts. Is that true?**

That's true. The Zoom plugin for Claude (`partner-built/zoom-plugin` in `anthropics/knowledge-work-plugins`) groups them under NumberManagement in its classic OAuth scopes reference. They include:

- `number_management_numbers:read:admin`, to view all phone number detail in "Number Management".
- `number_management_numbers:read:master`, to view and manage a sub account's phone number detail in "Number Management".
- `number_management_numbers:write:admin`, to manage phone number detail in "Number Management".

Of these three, `number_management_numbers:read:master` is the one described in terms of sub accounts, and its description says "View and manage" even though the name contains `read`. The reference gives descriptions for these scopes without listing associated APIs.